**What AI Fluency for Scientists (beta) teaches**

AI Fluency for Scientists (beta), a Claude Academy course, names three abilities that learners have by the end:

- Getting help with the analysis of sensitive data without sharing that data.
- Asking for answers that can be checked, with the code, assumptions and sources shown.
- Handing off a whole workflow and testing whether the result can be trusted.